Support preferences on anthropic.com and claude.ai are the purpose of two third-party cookies from Intercom, each lasting 1 week: `intercom-id-#######` and `intercom-session-#######`. Intercom also sets a longer-lived cookie on the same domains for functionality and security, with a 9-month lifespan, named `intercom-device-id-#######`. Visitors cannot refuse any of them, since they fall within Anthropic's necessary cookie category.